**`Shift+Tab` and leaving plan mode**

`Shift+Tab` does different things in Claude Code's plan mode, the permission mode where Claude researches and proposes changes before working. When no approval prompt is open, pressing it leaves plan mode. When the plan approval prompt is showing, the same shortcut approves the plan, which exits plan mode so that Claude starts editing. To get out from that prompt without approving, press `Esc` first and only then press `Shift+Tab`.